A draft email sits in the outbox of a Ruby developer at a grant-writing platform. It tells a nonprofit customer that Anthropic turned them down for its safeguards program, because the customer's status came back as `nil`.

The email shouldn't go out on that evidence. On Claude Platform, a customer's Enterprise Frontier Safeguards (EFS) status is the `programs.efs` value on their user profile. It is `null` (`nil` in Ruby, `None` in Python and Rust, `Optional.empty()` in Java) when the organization isn't set up for programs or when the customer isn't marked as eligible. An empty value says nothing about whether Anthropic declined the profile.

For a user profile that has been marked as eligible, a decline normally reads `rejected`. The developer should check for that value, and should investigate `nil` as an unexplained empty status.